**`←` while a tool is running**

`←`, pressed to background a Claude Code session while a tool is running, makes Claude Code wait up to about ten seconds for the tool to finish. It then moves the session, and Claude continues the response there. The wait is longer while a foreground subagent is running or a permission prompt needs your answer. A second `←` moves the session right away. If `Backgrounding cancelled` appears, do what the message says, then press `←` again. The move opens agent view, which is in research preview.